Claude Tag, Anthropic's product for using Claude in a Slack workspace, is meant for work that belongs to the team. Its way of working has three parts: a person tags Claude in Slack, the delegation takes place in the open, and everyone is kept in the loop. Team ownership of a task is therefore the sign that Claude Tag suits it.